A new autonomous AI tool has just opened for early trials, and the head of IT at a logistics company must decide whether to give it to every employee at once or start smaller.

Thomson Reuters faced the same choice with Cowork, Anthropic's product that lets Claude work with local files and complete tasks autonomously. According to CTO Joel Hron in a Q&A with Anthropic, when Cowork became available in early access the company did not push it enterprise-wide immediately. It piloted Cowork with a small group of employees who were already sophisticated Claude users. Hron said this gave Thomson Reuters a controlled way to evaluate how agentic workflows, in which the AI carries out tasks itself, perform against real enterprise tasks. The company already used Claude Enterprise and viewed Cowork as a natural extension of that investment.